**Q: Checking my understanding: with Anthropic's `anthropic_beta_telemetry_destination` Terraform resource, I leave `/v1/traces` off the endpoint URL because it gets added for me. Is that right?**

Yes. The API appends the per-signal path, `/v1/traces`, on delivery, so `endpoint_url` should not include it. That argument holds the base URL of your collector's OTLP/HTTP endpoint.

A path prefix is a different matter and is allowed. If your collector sits under `/otlp`, you can write:

```terraform
endpoint_url = "https://gateway.example.com/otlp"
```

Some collectors take traces on another path. In that case, keep `endpoint_url` as the base URL and also set `traces.endpoint_url`, which is part of the resource's optional `traces` settings.